# Parallel and sequential Claude Code sessions and the prompt cache

Parallel sessions, meaning Claude Code sessions running at the same time in the same directory, build matching prefixes and can read each other's prompt cache. A prefix is the start of a request that the API matches exactly against recently processed content. Sequential sessions face one more condition. Every conversation carries the branch and recent commits from a git status snapshot taken at startup, so they share the prefix only if that snapshot matches.